A ski-resort app needs its trip assistant to look up current road conditions on the internet. One teammate says this works "on AWS" and another insists that it doesn't. Both are right, because they mean different platforms.

Claude Platform on AWS, abbreviated P-AWS, is operated by Anthropic and has same-day parity. Amazon Bedrock is a third-party platform, in the same group as Google Cloud Vertex AI and Microsoft Foundry. Each has its own feature availability.

The server-side web search tool shows the gap: it is GA on Claude Platform on AWS and not supported on Bedrock. Web fetch splits the same way, and message threads are in beta on P-AWS but unsupported on Bedrock. The team should write down which platform it means before coding. For built-in web search, Claude Platform on AWS fits, though each feature still merits a check there.